**Troubleshooting: a Claude API cache pre-warm request is rejected**

*Symptom.* A Messages API request with `max_tokens: 0`, sent to load a prompt prefix into the prompt cache ahead of real traffic, returns an `invalid_request_error`.

*Likely cause.* The request also sets an option that implies output, which a zero-token budget cannot produce. Check it against these four settings:

| Setting | Feature |
|---|---|
| `stream: true` | Streaming |
| `thinking.type: "enabled"` | Extended thinking |
| `output_config.format` | Structured outputs |
| `tool_choice` of `{"type": "tool", ...}` or `{"type": "any"}` | Tool choice |

Any one of them is enough to cause the rejection. If your warm-up call is built by copying a user-facing request and changing only the token budget, look for these fields in the copy.

*Second cause.* The request was submitted through Message Batches, where `max_tokens: 0` is also refused. Pre-warming exists to cut time-to-first-token, a measure that has no bearing on batch processing. An entry written while a batch is processed would also probably expire before the follow-up request ran.

*Correct placement.* Send the pre-warm as an ordinary Messages API request when the application starts or on a scheduled interval. Wait for it to finish, then send user requests, which find the shared system-prompt prefix in the cache.

*Should you go back to `max_tokens: 1`?* Applications do use one-token requests as a warming workaround, but `max_tokens: 0` is preferred whenever the request allows it. The zero-token form bills no output tokens, leaves no stray reply to discard, and states its intent without ambiguity.